A finance partner asks Olu, the Primary Owner of a seat-based Claude Enterprise organization, which models account for this quarter's costs. Olu opens Analytics and sees no spend reports at all.

The place for this question is the "How much is Claude costing?" section of the Overview page in Claude usage analytics for Team and Enterprise plans. It shows usage limits, spend concentration, total spend and spend by model. Total spend graphs both actual spend and list price. Total spend and spend by model can each be viewed for month-to-date, quarter-to-date, year-to-date or 1 year.

Olu's empty view follows from his plan type. On a seat-based Enterprise plan, spend reports appear only if the organization has enabled usage credits. Even then, the data covers overage spend only, and usage within seat-based allotments is not included. Enterprise Admins cannot view Spend analytics.